Keeping many agents organized takes a few kinds of information, and the Claude Managed Agents beta gives each its own field. A readable label is mandatory and goes in `name`. An explanation of what the agent does is optional and goes in `description`. Any key-value pairs that you want to attach for tracking, with keys of your choosing, go in `metadata`.